**Q: Claude for Legal's DPA review only works from the controller's side, correct?**

No, it works from either side. DPA Reviewer, an agent in the `privacy-legal` plugin of Anthropic's Claude for Legal, reviews a DPA (data processing agreement) against your team's playbook as controller or as processor. The same plugin includes DSAR Responder, which drafts acknowledgments and substantive responses to DSARs (data subject access requests) within statutory timelines.

```
/privacy-legal:dpa-review
/privacy-legal:dsar-response
```

The first command runs DPA Reviewer and the second runs DSAR Responder. Anthropic describes every output as a draft for attorney review, with explicit gates before anything is filed, sent or relied on.